The developer of a travel itinerary agent is writing a configuration layer. Each trip-planning job should have a token allowance, and occasionally a job must carry a partly spent allowance over from an earlier request. She needs the exact shape to send to the Claude API.

The shape is the `task_budget` object, placed in `output_config`. It belongs to task budgets, a beta feature (header `task-budgets-2026-03-13`) supported on models such as `claude-sonnet-5-6`. It has three fields:

- `type` is always `"tokens"`.
- `total` is the number of tokens Claude can spend across the agentic loop, including thinking, tool calls, tool results and output.
- `remaining` is optional and holds the remainder carried over from a prior request. When omitted, it defaults to `total`.

A new job needs only the first two fields. A carried-over job might send:

```json
{ "type": "tokens", "total": 64000, "remaining": 40000 }
```